`approval.by` and `approval.at` are two conditionally required fields in the geometry estimate contract of Anthropic's claude-for-manufacturing plugin. The first is a string or null and names the estimator who ruled on the estimate. The second is a timestamp with a time zone, or null, following rule 4 of the plugin's handoff contracts. Both become required whenever `approval.status` is not `draft`, meaning it is `confirmed` or `declined`. The contract's sample draft leaves them null:

```yaml
approval:
  status: draft
  by: null
  at: null
```